**Quick one: fresh agent in Claude Managed Agents, then three update calls, one of which changed nothing. What version am I on?**

Version 3. The number is a sequential integer that begins at 1 and increments only when `POST /v1/agents/{id}` actually changes the agent. You started at 1 and the two real edits produced versions 2 and 3. The call with no changes created nothing and returned whichever version was current at that point.

Every version is immutable, and the agent's history is append-only. Versions 1 and 2 stay exactly as they were written and can't be edited. Any later change, including one that puts an older prompt back, is added to the end of the history as version 4.